The 8am MyCase plugin, which connects Claude to 8am's legal practice management software MyCase, has each user sign in with their own MyCase account. Every request then runs as that user, under the MyCase permissions the user already holds. As the listing puts it, "Claude can see and change only what your MyCase user can."